Memory store capacity in Claude Managed Agents (beta) is limited by count and by size. One store, the collection of text documents an agent keeps across sessions, accepts a maximum of 10,000 memories. Every memory, meaning one path-addressed document, is capped at 100 kB, which comes to roughly 25k tokens. The recommended way to organize content within these bounds is a large number of small files, each focused on one subject, and not a handful of big ones.